**I'm not a lawyer. Does the ip-legal cease-desist skill treat me any differently?**

Yes. For non-lawyer users, the cease-desist skill in Anthropic's claude-for-legal ip-legal plugin adds text to its pre-delivery gate, the warning shown before the draft. It asks whether you have reviewed the letter with an attorney and, if not, provides a one-page brief: parties, rights asserted, infringing conduct, demand, posture, flagged risks, what could go wrong and specific questions.

To find counsel, it points to your professional regulator's referral service: the state bar in the US, SRA/Bar Standards Board in England & Wales, or the Law Society in Scotland, Northern Ireland, Ireland, Canada and Australia. It also mentions referral rosters at the ABA IP section, US state IP associations and CIPA/ITMA (UK).